A site reliability engineer has a folder of on-call instructions at `.claude/skills/oncall/` in his team's repository. It has outgrown plain instructions: he wants it to bring along a dedicated agent, a hook, and an MCP server, all kept in the same folder.

Claude Code can load a skill folder as a plugin. A skill is a folder with a `SKILL.md` file, and adding a `.claude-plugin/plugin.json` to a personal or project skill folder lets Claude Code load it as a plugin named `<name>@skills-dir`, with its own agents, hooks, and MCP servers:

```text
.claude/skills/oncall/SKILL.md
.claude/skills/oncall/.claude-plugin/plugin.json
```

Two conditions apply. In a project's `.claude/skills/`, as here, the workspace trust dialog must be accepted first. In either the personal or the project location, the administrator must not have blocked skills-directory plugins.